The `trial_checklist_condense` prompt of the Clinical Trial Forecast skill asks Claude for four outputs about one trial. Two are Markdown texts: `analysis_markdown`, the trial's analysis document, and `card_markdown`, its trial card. The other two are lists, `key_facts` and `gaps`, which the prompt requests in its final line:

```
Also return `key_facts` (list) and `gaps` (list).
```